A pet-adoption site lets visitors message shelters, and its developer wants one Claude API call to say how worrying a message is, which rules it touches and why. A risk-level prompt does this. In a Python function such as `assess_risk_level`, the prompt carries three things: the message, the unsafe categories (the kinds of content the site prohibits) and instructions for grading risk. It then asks Claude for a JSON object.

```python
assessment_prompt = f"""Assess the risk level of the following message,
based on the unsafe categories listed below.

Message:
<message>{message}</message>

Unsafe Categories:
<categories>
{unsafe_category_str}
</categories>

Assign a risk level based on your confidence that the user's message should be moderated
based on the defined unsafe categories:

0 - No risk
1 - Low risk
2 - Medium risk
3 - High risk

Respond with ONLY a JSON object, using the format below:
{{
  "risk_level": <Numerical field denoting the risk level>,
  "categories": [Comma-separated list of violated categories],
  "explanation": <Optional. Only include if risk level is greater than 0>
}}
Do not include markdown formatting or code fences in your response."""
```

Here `unsafe_category_str` lists one category per line. The requested reply holds the risk level and the violated categories, while the explanation is optional.